Workload Authorization Grant (WAG), an open standard for agent access built on OAuth, responds to a limit that Anthropic described when announcing support for it on December 8, 2026. Anthropic said that authorization today often assumes a person is behind every request. The assumption works when an agent acts for one person and can use that person's sign-in. It breaks down when agents work on behalf of teams and organizations, where they often rely on a shared API key or a service account.